A gardening Q&A site wants Claude to draw on two trusted horticulture sites and avoid a spammy one. The developer fills in a list of approved sites and a list of banned sites, pasting full `https://` addresses, and the Messages API returns a 400 error.

Claude's web search tool accepts `allowed_domains` or `blocked_domains`, but never both together, and a request that includes both gets a 400 error. Since `allowed_domains` includes results only from the listed domains, the approved list alone meets this site's goal.

The entry format also needs fixing. Each entry is a bare domain with an optional path and no scheme, such as `example.com` or `example.com/blog`:

```json
{
  "type": "web_search_20250305",
  "name": "web_search",
  "allowed_domains": ["example.com/blog", "trusteddomain.org"]
}
```